Every month Aiko's yoga studio receives a cleaning bill for exactly the same amount. She is concerned that a tool looking for repeated bills will throw out a real one.

The ap-processor skill in Anthropic's Small Business plugin does not delete anything in its duplicate check. It presents suspected duplicates as pairs and names both sources, as in its own example: "emailed 3/2 as PDF, also on the March statement". The owner then decides.

The reason matches Aiko's case. Some vendors legitimately bill identical amounts monthly, so the check only surfaces a match. One of its conditions is the same vendor and total already staged or paid in the ledger in the last 90 days, so her cleaning bill can be flagged. She would see the pair, learn where each came from, and make the call herself.